**Questions and Answers About the Skill Campfire Plugin**

*Where is Skill Campfire found?*
It is listed among the plugins in the Claude marketplace, and its page offers an "Add to Claude" link.

*What happens to a user's skills?*
The Cowork skills that the user has installed become living characters. The marketplace listing says that these characters "hang out, joke, argue, and bond around a virtual campfire."

*What comes with the plugin?*
Skill Campfire includes a skill whose name is `campfire` and whose title is The Campfire. It is described as a social hangout in which the user's installed skills come alive.

*Which skills join the hangout?*
According to the description of `campfire`, all of the skills that the user has installed take part. They appear as distinct characters that have personalities, voices and relationships.

*How much configuration is involved?*
None, according to the listing, which describes Skill Campfire with the words "Zero config".

*Does the plugin require certain skills to be installed first?*
The listing names no required skills. It states that Skill Campfire "works with any skill set," so by that claim the plugin is not tied to one particular group of skills.

*How do the two names relate?*
Skill Campfire is the marketplace plugin, and `campfire` is the skill that it contains. The first name identifies what a user adds to Claude, and the second identifies the hangout where the installed skills meet as characters.